**Surely chopping numbers off the end of an embedding ruins it? A coworker says it's fine with `voyage-code-4`, and I'm skeptical.**

Your coworker is right about this model. `voyage-code-4` returns 1024-dimensional floating-point vectors by default, and it also offers 256, 512 and 2048 dimensions. Voyage AI models that support several output dimensions like this generate Matryoshka embeddings: a single vector carries coarse-to-fine representations, the result of a technique called Matryoshka learning.

Truncation is the intended way to shorten such a vector, with two rules. Keep the leading subset of dimensions, not an arbitrary selection, and normalize the shortened vector again afterward. Going from 1024 to 256 means retaining the first 256 values and rescaling to unit length. This applies to multi-dimension Voyage AI models, so check that yours is one before cutting.